**Scope of Inference hooks: default checks and beta checks**

Inference hooks cover prompts and tool calls by default. In beta, they can also cover uploaded files and the Microsoft Purview sensitivity labels (MIP labels) on those files. Each item in scope goes to an AI security server that the organization selects, and Claude holds it until the server returns a verdict of allow or deny. Organizations that aren't on Claude Enterprise don't have the feature.